**Q: I told launch-your-agent I wanted a daily news roundup covering the last two weeks, and it stopped to ask me about that. Why does it care?**

You triggered the skill's cadence vs lookback consistency check. Cadence is how often the Claude Managed Agents run happens, and lookback is the window of data each run covers. When the two disagree, as with a daily run and a 14-day lookback, every run produces mostly repeated content. The launch-your-agent skill resolves the mismatch on the spot with one question rather than silently deferring it. That question offers three fixes: a shorter window, a less frequent run, or a memory store that tracks what has already been reported.